**How to write the three intake documents**

Step 3 of the prospect-intake skill, part of Anthropic's Claude for Financial Advisors plugin for Claude Cowork, turns a prospect's consolidated account data into three markdown files. The skill gives Claude this procedure.

1. **Use the standard names in the working folder.** The prospect summary (output A) is `prospect-summary.md`, the analyst handoff (B) is `analyst-handoff.md`, and the what-to-expect memo (C) is `what-to-expect.md`.

2. **Check for existing files.** Files from another prospect or from an earlier intake are never replaced. If any one of the three names is already present, add the first number that is free for all three before `.md`:

```
prospect-summary-2.md
analyst-handoff-2.md
what-to-expect-2.md
```

   The next number after that is `-3`. The chosen names are used from then on, including for the files the compliance review writes, such as `prospect-summary-2-compliance-redraft.md`.

3. **Read the template before writing each output.** Templates live in the skill's `templates/` folder, for example `templates/prospect-summary-template.md` and `templates/analyst-handoff-template.md`. A template is the skeleton of its output, so its section headings and line labels stay as written.

4. **Fill every field.** Where no file showed the data, write "— not shown on file provided" rather than leaving a silent blank.

5. **Apply Inferred vs. Read to every figure.** This flag separates numbers read directly off a file from numbers that were computed, assumed or taken from a prior conversation. It applies to all three outputs, so a computed number in the prospect summary or the what-to-expect memo needs the same flag it would get in the analyst handoff.